"Absent is not zero" is a rule of the bid comparison in Claude for Manufacturing's supplier-quote-request skill. A missing tooling price reads "not stated" rather than $0, and a missing lead time is not treated as the fastest. Bids in different or unstated currencies are not ranked against each other; nothing is converted and each stays as stated. Below the tables, the comparison lists the suppliers who have not responded, with days past due, and every off-format bid with its `fields_missing`.